Customers of a garden-irrigation service complain that its planning agent spends too long mulling over simple questions. The developer built it on Claude Managed Agents and hopes to shrink the reasoning by passing a smaller token count, as an older script did.

That script used extended thinking, the deprecated setting where a request carries `thinking.type: "enabled"` and `budget_tokens`. Setting such a budget is possible only on the Messages API. Managed Agents does not offer extended thinking as something a developer configures, so `budget_tokens` has no place in the agent's setup.

The control to use is effort, which is set on the agent's model and steers how deeply the agent thinks. Managed Agents picks the thinking mode by itself. Claude 4.5 models get manual thinking with a fixed budget that can't be changed, and newer models get adaptive thinking.